`/doctor` and `/mcp` are the first two commands to try when a Claude Code problem doesn't match any known troubleshooting case. Both are run inside Claude Code. `/doctor` performs a setup checkup: an automated check of your installation, settings, extensions, and context usage, with proposed fixes it can apply after you confirm. `/mcp` shows MCP server status.